**Q: Our work is mostly on the support side, with phones, chatbots and chat rather than meetings. Does the Zoom plugin have anywhere to send those questions?**

Yes, each of those product areas has its own skill. The `zoom-general` reference skill, in the partner-built Zoom plugin of Anthropic's knowledge-work-plugins repository, maps them this way:

| Goal | Skill |
|---|---|
| Collaborative browsing for support | `zoom-cobrowse-sdk` |
| Contact Center apps and channel integrations | `contact-center` |
| Virtual Agent web/mobile chatbot experiences | `virtual-agent` |
| Zoom Phone integrations (Smart Embed, Phone API, webhooks, URI flows) | `phone` |
| Team Chat apps and integrations | `zoom-team-chat` |
| Browser/device/network preflight diagnostics before join | `probe-sdk` |

A mobile chatbot built on Virtual Agent would therefore go to `virtual-agent`, and a check of a user's device and network before joining would go to `probe-sdk`.